**I linked my bank accounts to Personal Finance in Claude. What happens to that when I move my account to my employer's Team plan?**

Personal Finance doesn't come with you. The feature isn't available on Team or Enterprise plans, so it's among the things left out when a personal Claude account migrates into an organization. Unlink your banks before you move. Do it while you still have access to the personal account, because that account closes when the move finishes (a few weeks later if you subscribed through the Apple App Store), and you can't open it after that.